Three contractors on a solar-installation quoting tool each prefer a different language, and one of them must write the small service that picks up agent jobs and launches a container for each.

All three can. For Claude Managed Agents (beta) on a self-hosted environment, where tools execute on the team's own infrastructure, the mid-level work poller yields work items from Anthropic's queue and leaves dispatch to the caller. Its name differs by SDK:

- Python: `client.beta.environments.work.poller(...)`
- TypeScript: `new WorkPoller({client, environmentId, environmentKey, autoStop})`, imported from `@anthropic-ai/sdk/helpers/beta/environments`
- Go: `environments.NewWorkPoller(ctx, client, environments.WorkPollerOptions{...})`

Whoever writes it starts a fresh container per item and skips items whose `work.data.type` is not `"session"`. The poller uses the environment key, but that key stays out of the launched containers, because it gives access to every session in the environment.